**What is `"drop_block"` doing in the preserved thinking migration? I'd like to know the exact turn where a conversation loses its thinking.**

That is what the Measure step answers. Measure is the third step of `/claude-api preserved-thinking-migration`, a subcommand of the `claude-api` skill in Claude Code. It takes the multi-turn sessions captured from your integration and replays them with `"drop_block"`. The result names the conversations that lose `thinking` blocks, the turn at which each loss happens, and the reason. Under preserved thinking, a block stops being valid once the `system` prompt, `tools`, or messages before it change. Each replay is a real Messages API request billed at the model's normal rates, sent only after you approve the stated cost.